**I closed the dialog halfway through hooking up our S3 bucket for Enterprise Frontier Safeguards. How do I get back to it?**

Open the **Data retention** page in the Claude Console (`https://platform.claude.com/data-controls/retention`) and select **Organization** at the top. Under **Storage destinations**, click **Finish setup** to resume a dialog that you already started; **Connect storage** begins a new one. A storage destination is the Console's record of your bucket.

Check which organization you're in first. For customer-owned storage on Amazon S3 with Enterprise Frontier Safeguards (in beta), sign in to the Anthropic organization whose workspaces will use the bucket, because the IAM roles accept only that organization's ID. An Organization Admin connects the bucket.